Tomás inherited a colleague's Python notebook for a warehouse shift assistant, modeled on the Claude Academy course on Claude with Google Cloud's Vertex AI. Two functions have nearly the same name, differing by one letter, and he is tempted to delete one as a duplicate.

Both are needed, because they do different jobs in Claude tool use. When Claude wants a function run, its message contains a `"tool_use"` block, which is its request for that call. The plural function, `run_tools`, collects the `"tool_use"` blocks in Claude's message and calls `run_tool` for each one. The singular function, `run_tool(tool_name, tool_input)`, handles one request: it checks the tool name, calls the corresponding function with the input, and returns the result. When Tomás adds a new tool, its case belongs in `run_tool`, while `run_tools` keeps doing the collecting.